**Second-run and tie rules for eval hill-climbing**

Two rules in the `/claude-api hillclimb` loop settle ambiguous rounds when tuning a Claude-powered app. The second-run rule covers a round where the train score (cases read while iterating) went down but the test score went up. At low rep counts, meaning few repeated runs per case, this is treated as noise, and the change is kept only if the pattern repeats on a second run. The tie rule says that when rounds tie, the later round is preferred.